While installing a plugin in the Claude Code VS Code extension, QA engineer Ravi filled in a short form and mistyped a value. He has also heard the plugin takes more settings than he was asked about, and he's considering reinstalling it.

The form that appears after an install from the plugins dialog asks only for the plugin's required configuration options that aren't set yet and have no default, so other options may not have appeared. To set or change any option, he types `/plugins` in the prompt box to open the dialog and finds the plugin's row. There he clicks the **Configure options** gear icon. If the row has a **More actions** button (three dots) instead of the gear, he opens that menu and selects **Configure options**.